**Q: Claude gives me zoom coordinates on a downsized copy, but I want to crop the full-size file. Don't I need separate x and y scale factors?**

One factor is enough in the Claude Cookbook's Python zoom tool, because the resize that produced Claude's copy preserved the aspect ratio. Inside `handle_zoom()`, `original` is the full-resolution Pillow image and `view_w` is the width of the copy Claude saw. Each coordinate is multiplied by their ratio and rounded, the box is cropped from the original, and the crop is enlarged with LANCZOS resampling to `zoom_size()`, the largest aspect-preserving size within the model's image limits:

```python
scale = original.width / view_w
box = (round(x1 * scale), round(y1 * scale), round(x2 * scale), round(y2 * scale))
cropped = original.crop(box)
zoomed = cropped.resize(zoom_size(cropped.width, cropped.height), PILImage.Resampling.LANCZOS)
```